**Worked example: a channel picker built on Zoom's Chatbot API**

The Zoom plugin is a partner-built Claude plugin in the anthropics/knowledge-work-plugins GitHub repository. Its purpose is planning, building and debugging Zoom integrations. The plugin's team-chat skill includes an example titled "Dropdown Selects (Chatbot API)", which covers dropdowns, meaning menus from which a person picks an option.

Suppose a developer wants a chatbot to ask someone which channel a weekly summary should go to. Picking a channel is one of three uses that the example names for dropdowns. The other two are selecting a user and selecting from a fixed list.

The skill's three-step pattern applies to this case as follows:

1. **Send a card.** The bot sends a card, a structured chat message, that contains a select/dropdown element. Here the options are channels.
2. **Let the user choose.** The person selects an option and submits it. The pattern also allows the user to trigger an action in place of submitting.
3. **Handle the selection.** The choice is handled via webhook, an HTTP callback that the developer's app receives. The app then updates state, which in this case means recording the chosen channel as the destination for the summary.

If the bot instead asked which teammate should own the summary, the dropdown would select a user. If it asked whether the summary should be short or detailed, the options would come from a fixed list. The example gives one pattern, and the three steps do not vary by use.